What does a `202` mean here? The developer of a pet-boarding reservation tool expected `200` after a test request from Claude and is ready to file a bug. In a Claude Enterprise MCP tunnel, the `status` field of a `request completed` line in the `mcp-proxy` log is the response from the MCP server. On the line whose `request_host` is the connector's hostname, the values read like this:

* `200` or `202` at the time of the request means the tunnel works, so there is no bug.
* `401` before sign-in is normal.
* `404` can mean a wrong path in the connector URL.

Another status for the test call, or no line for it, means tracing where the request failed: first the tunnel client's connection, then the TLS handshake, then the proxy's routing. For a research preview tunnel, this applies on release 3.0.0 or later only.